**Should a skill list every tool that could work?**

**Q:** Several Python libraries can handle PDFs, so my Agent Skill says "You can use pypdf, pdfplumber, PyMuPDF, or pdf2image..." More choice seems helpful. Any downside?

**A:** That line offers too many options. When multiple tools or approaches could work, an Agent Skill should pick a default and mention the alternatives briefly, rather than presenting them all as equals. A clear default with an escape hatch looks like this:

````markdown
Use pdfplumber for text extraction:

```python
import pdfplumber
```

For scanned PDFs requiring OCR, use pdf2image with pytesseract instead.
````

Here pdfplumber is the default, and the alternative comes with the condition that calls for it. Too many options with no clear default is a common reason an agent wastes time on unproductive steps.